**Attestation exists, but no Activity Feed event is that old. Bug?**

*The Security posture endpoint in the Compliance API shows an attestation dated before the first activity I have for that control.*

That can happen without anything being broken. The Compliance API Activity Feed does not record every Security posture change. As a result, an attestation's time can be earlier than the feed's first activity for the same security control. There are also rare cases in which a change produces no activity whatsoever. Don't build logic that assumes each attestation has a matching feed event; a daily comparison of your stored activities with the endpoint's current results is how you find such gaps.